**High risk** and **Medium risk** are the levels that risk detection in self-hosted Claude Managed Agents gives to the agent sessions it flags. A High risk session is flagged and goes in the email after a daily check if email is set up. It also counts toward automatic pause, where risk detection pauses an agent, if the session was created in the last 24 hours. A Medium risk session is flagged, and no email is sent.